The knowledge-synthesis skill in Anthropic's enterprise-search plugin gives Claude five signals that results from different sources concern the same thing. The text is the same or very similar. The author or sender is the same. The timestamps fall within a short window, meaning the same day or adjacent days. The results refer to the same entity, such as a project name, document or decision. One source references another, with wording like "per the email" or "see the doc."